Most complaints at a furniture repair shop never reach a review site. They arrive as emails, support tickets and payment disputes, and the owner doubts that star ratings tell the whole story. The review-reputation skill in Anthropic's small-business plugin has an example report, written for the sample business Okonkwo Mechanical, that draws on more than public reviews. It lists every place it gathered customer signals and gives a count for each:

```
Google reviews (export)      14 in window
Yelp (web, partial)           6   — page shows most recent only
PayPal disputes               2
HubSpot tickets               9
Gmail threads                11
Shopify orders                —   not connected
```

Google reviews came from an export the owner downloaded, and Yelp was read from the web. Shopify orders stay in the list, marked "not connected," so the reader can see what was missing.